**Q: Claude's quarterly report shows Enterprise carrying our revenue. How do I find out why, so we can repeat it?**

Follow up in Claude.ai with a request for a detailed analysis document on that one segment. After reading the report, say which cuts of the data you want: performance by rep, the industries or company sizes that convert best, and the characteristics of your highest-value deals. For example:

> Take the Enterprise segment data and create a detailed analysis document. Break performance down by rep, identify the best-converting industries or company sizes, and analyze what our highest-value wins have in common. I want to know what makes Enterprise work so we can replicate it.

The same approach suits any other area of the report that you want to examine closely.